An IT coordinator at an architecture firm is building a staff directory from Zoom accounts, with a detail view showing when a person last signed in.

The partner-built Zoom plugin in Anthropic's knowledge-work-plugins repository shows both queries in its Zoom GraphQL API (Beta) reference. The list query asks for the first 100 users, returns each as a `node` inside `edges`, and includes `pageInfo` for paging:

```graphql
query ListUsers {
  users(first: 100) {
    edges {
      node { id firstName lastName email department type status }
    }
    pageInfo { hasNextPage endCursor }
  }
}
```

For the detail view, `user(id: $userId)` fetches one person, with the variable declared as type `ID!`:

```graphql
query GetUser($userId: ID!) {
  user(id: $userId) {
    id firstName lastName email department
    timezone type createdAt lastLoginTime
  }
}
```

The reference's sample variables are `{ "userId": "user_abc123" }`. The `lastLoginTime` field is the one she displays for the last sign-in.